A freight brokerage wants Claude to fill in forms on its carrier portal and nowhere else. The operations administrator has already set Claude Desktop's `builtinBrowserDefaultDomainPolicy` to `block`, and now Claude cannot open the portal either.

The missing piece on a third-party (3P) deployment is `builtinBrowserAllowedDomains`, a string array available since version 2.2553.0. It names the sites Claude may open, read, and act on in the built-in browser while the default policy is `block`. Staff can still view other sites themselves.

```json
{
  "builtinBrowserDefaultDomainPolicy": "block",
  "builtinBrowserAllowedDomains": ["portal.example.com"]
}
```

Listing a site does not override a block. If `builtinBrowserBlockedDomains` or Anthropic's site safety list blocks it, it stays blocked to Claude. Where the safety list only asks for confirmation, Claude works with the listed site and does not ask each time.